Five characters, `&`, `<`, `>`, `"` and `'`, must be converted to HTML entities whenever outside text is written into a Claude for Legal dashboard's table cells, summary lines, chart labels or tooltips. Outside text means anything not from the current session: vendor names, matter descriptions, diligence findings, counterparty contract text, open-source package and license fields in third-party manifests, and strings supplied by a user or a virtual data room (VDR). No dashboard is exempt under the dashboard template in Anthropic's claude-for-legal repository.